# Identifying sessions, subagents and teammates in Claude Code

Work in Claude Code can be spread over background sessions, subagents that a session starts, and in-process teammates that have a `name@team` address. Version 2.1.290, released on October 5, 2026, changed how each of these is identified.

**Sessions, from the command line.** The release added name forms of two commands, `claude attach <name>` and `claude logs <name>`. A piece of the session's name is accepted where the id would go, so `claude logs refactor` can reach a session named `auth-refactor`.

**Subagents, from a plugin hook.** The `tool.check` event is the permission check that plugin hooks see. It gained `agentId`, which lets a hook distinguish a check made for a subagent from a check made for the main session. The question and verdict that a mod's `tool.check` hook reads also gained `ceiling`, which names the approval an organization requires for the tool in question.

**Teammates, in Agent results.** For an in-process teammate, the release assigned two fields as follows:

| Field | Value |
|---|---|
| `agent_id` | The teammate's agent ID |
| `teammate_id` | Its `name@team` address |

Code that needs the address should read `teammate_id`. The same change narrowed TeammateIdle hooks, which stopped firing from a teammate's subagents or forks.